`block.ID` is the `tool_use_id` of a tool call in the Claude Go SDK, and it is the first argument to `anthropic.NewToolResultBlock(toolUseID, content, isError)`. The tool's output comes second, and the last argument is `false` when the call succeeded. Each returned block is appended to a `[]anthropic.ContentBlockParamUnion`, and the full slice then travels in a single user turn.

```go
toolResults := []anthropic.ContentBlockParamUnion{}
// for each tool call:
toolResults = append(toolResults,
    anthropic.NewToolResultBlock(block.ID, result, false))
// after the last one:
messages = append(messages, anthropic.NewUserMessage(toolResults...))
```